Some time back, the maintainer of a poetry archive signed up directly on the Voyage AI platform and used its key to find poems with related themes. Current examples mention `ai.mongodb.com` and keys made in MongoDB Atlas, and she is unsure where her older key stands.

The two kinds of key are treated differently. Claude Platform's embeddings guide covers Voyage AI because Anthropic offers no embedding model, and its examples assume a model API key from Atlas. Embeddings are the numeric text representations behind her theme matching.

For anyone holding a key from the Voyage AI platform instead, a migration path is documented. The MongoDB documentation has a tutorial called [Migrate your applications to use the Atlas Embedding and Reranking API](https://www.mongodb.com/docs/voyageai/tutorials/migrate-to-atlas/), and that is where she should begin. Once she works with an Atlas model API key in Python, the `voyageai` package must be version 0.3.7 or later.